`subagents.inline_agents` needs no opt-in on the `multiagent_20261001` type in Claude Managed Agents (beta). It is enabled by default, and so is its parent setting, `subagents`. With both defaults in place, the agent can delegate to agents that it defines itself, and is not confined to a roster of agents declared in advance. That behavior holds unless the configuration says otherwise, for example by giving `subagents.inline_agents` the value `{"type": "disabled"}`.